**We sometimes invite contractors into channels as Slack guests. Can I control how Claude behaves while one of them is there?**

That is the job of the Claude Tag `guest_policy` setting, which decides what Claude does in a Slack channel while a Slack guest is in it. It has three values. With `{"type": "allow"}`, Claude answers in the channel. With `{"type": "restrict"}`, Claude does not answer. With `{"type": "channel_only"}`, Claude answers using only the Bundles attached to the channel itself. Null clears the setting. The beta Claude API endpoint `POST /v1/organizations/claude_tag/slack_channels` accepts it in `settings`:

```json
{
  "slack": { "channel_id": "C0456EFGH", "workspace_id": "T0123ABCD" },
  "settings": { "guest_policy": { "type": "channel_only" } }
}
```